**Q: I'm new to building bots for Zoom Team Chat. When my bot sends something through the Chatbot API, is it a plain string of text, or is there a format I need to learn?**

There is a format. The team-chat skill in the partner-built Zoom plugin for Claude, found in the anthropics/knowledge-work-plugins repository on GitHub, explains that Chatbot API messages use a card-like JSON structure. These structures are often called "message cards", which is the term to look for when reading about them.

A card has a `content.head` for its title and optional subhead, and a `content.body` holding an array of blocks. Text goes into a `message` block inside that body. The skill points to its `references/message-cards.md` file as the component reference.